`./scripts/bootstrap` and `./scripts/build` are the two setup scripts of the GitHub repository anthropics/anthropic-sdk-csharp, which holds the Anthropic SDK for C#. The repository's CONTRIBUTING.md lists them under "Setting up the environment", with the bootstrap script first and the build script second:

```sh
$ ./scripts/bootstrap
$ ./scripts/build
```

Running the pair installs the required dependencies and builds the SDK.